**Claude's approval vanished after a small commit**

Ana, a data engineer, had an approval from Claude on her pull request. She pushed one more commit to rename a column, and the approval showed as dismissed. She wondered whether a teammate had removed it or whether the integration was broken.

The likely explanation is Claude Approvals itself, the feature that reads `.claude/approvals.yml` to decide who has to approve a pull request and when Claude may approve it. When it evaluates a new push, it normally asks GitHub to dismiss Claude's own approval. Claude then approves the new commit only if the **Claude Approvals** check passes again.

Ana should look at that check on her latest commit. Her colleagues' approvals follow a different rule: one that GitHub hasn't dismissed can count if the diff's text matches the approved version, and can stop counting if the text differs.